Two optional claims, `actor_iss` and `actor_sub`, name the caller that created a session in self-hosted Claude Managed Agents. They can be present in the token of a tool call when single sign-on is in use. The token is the short-lived JWT that the server signs to name the agent for an MCP server or gateway. Treat `actor_sub` as a record of who created the session and never as that caller's approval of the tool call, because each call is chosen by the model.